**Q: If I add a request header carrying a credential to the `ant` CLI, `--debug` will log the whole value unless I register the header somewhere. True?**

True. The place to register it is `sensitiveHeaders` in `internal/debugmiddleware`, and a request header missing from that list is logged in full by `--debug`. For that reason, REVIEW.md in anthropics/anthropic-cli tells reviewers to report as Important, alongside functional bugs, a new request header that carries a credential and is not in `sensitiveHeaders`. A pull request that introduces such a header should add it to the list as well.